Cost per completed task is the measure that builders on the Claude API will be shown how to take for an agent they already have. After the initial measurement, Claude Code is used to find savings in the API application and apply them, and a repeat measurement allows the two results to be compared. Anthropic and AWS will demonstrate this as the second before-and-after comparison in their October 21, 2026 webinar, "Tokenomics on AWS."